Before letting an assistant look after her Azure DevOps pull requests, Hannah, a data engineer, wants to know where on her laptop the sign-ins actually sit. She set up git years ago and no longer remembers how it saves her password.

Claude Code's `/ship` and `/steward` commands call the web API of GitLab, Bitbucket, or Azure DevOps, and they can send it the token or password that git keeps for the repository's HTTPS address. That sign-in lives in the git credential helper, the part of git that saves credentials. If Hannah's helper is `store`, the sign-in is unencrypted on disk, so her choice of helper is the thing to check.

A token that she pastes into a Claude Code sign-in dialog goes somewhere else: it's kept in the macOS Keychain or with her Claude login.